A junior attorney at a publishing house rushed through the background questions on a royalty dispute, leaving only a few vague lines about what happened. Now she asks for the demand letter and hopes that the gaps will get patched along the way.

The litigation-legal plugin in Anthropic's claude-for-legal repository splits this work in two. The `demand-intake` step produces the intake record, and the `/demand-draft` skill turns a completed intake into a draft letter. Rewriting the intake is something `/demand-draft` does not do. If the intake is thin, the skill tells Claude to send the user back to `demand-intake`.

The skill's reasoning is that "The draft is only as good as what it reads from." It also refuses outright when the intake file is missing, or when its strategic block is empty for a material demand. She fills out the intake properly, then runs `/demand-draft` again.